List Plugin Shares (`GET /v1/organizations/plugins/{plugin_id}/shares`) in the Claude API's Plugins API has a rate limit of 300 requests per minute. The limit is counted for the organization the key was created in, or for the parent organization if the key has no organization of its own. It is not reserved for this endpoint: all Plugins API `GET` and validation requests share it. The Plugins API serves Claude Enterprise organizations only.